`/claude-api managed-agents-onboard` behaves in three ways, depending on what follows it:

```
/claude-api managed-agents-onboard
/claude-api managed-agents-onboard https://...
/claude-api managed-agents-onboard deep-researcher
```

The first line has no argument and runs the Claude Managed Agents onboarding interview. The second supplies a URL, and the page it names replaces the interview. The third supplies a quickstart name, here `deep-researcher`, and onboarding proceeds from that template.